Timing data from a brief task at `low` effort, showing that it still takes too long, is one valid ground for removing Claude's reasoning step. The other is temporary: an application whose development and tests all ran without thinking can go on that way until someone retests it. These two circumstances are the ones that call for turning off thinking with `thinking.type` on the Claude Messages API, on models that support it.